**A donated desktop becomes the agent host**

A school makerspace repurposes an old desktop to run an agent that checks students' 3D-print files. Docker was installed on it years ago and never updated. The volunteer developer wants the server reachable only from that desktop for now.

The Docker Compose stack for self-hosted Claude Managed Agents matches that goal. It publishes port 8400, where the server takes API requests, on the Docker host's loopback address, `127.0.0.1`. The Docker version matters, though. Under some earlier releases, machines on the host's local network can reach a port that is published on loopback, which here would include student laptops. He should upgrade to Docker Engine 28.3.3 or later before starting the stack.

If the teachers later need access from their own computers, he can publish the port on another address by setting `CMA_PUBLISH_ADDRESS` in `.env`.